# Configuration walkthrough: from one cache TTL to two in a TypeScript agent on Amazon Bedrock

A team runs a Claude Agent SDK agent on Amazon Bedrock and wants prompt cache entries to outlast the 5-minute default TTL.

**Version 1: one hour for all requests**

```typescript
import { query } from "@anthropic-ai/claude-agent-sdk";

const options = {
  env: {
    ...process.env,
    CLAUDE_CODE_USE_BEDROCK: "1",
    ENABLE_PROMPT_CACHING_1H: "1",
  },
};

for await (const message of query({ prompt: "Summarize this project", options })) {
  console.log(message);
}
```

`CLAUDE_CODE_USE_BEDROCK` needs valid AWS credentials, and the query fails if they are absent. The Python SDK takes the same two variables as `ClaudeAgentOptions(env={"CLAUDE_CODE_USE_BEDROCK": "1", "ENABLE_PROMPT_CACHING_1H": "1"})`.

This version is broad. Claude Code keeps two TTL buckets: the main conversation, made up of the team's own turns and inline helpers, and everything outside it, such as subagents. `ENABLE_PROMPT_CACHING_1H` requests one hour for both, and 1-hour writes carry a higher rate than 5-minute writes.

**Version 2: one hour for the main conversation only**

```typescript
const options = {
  env: {
    ...process.env,
    CLAUDE_CODE_USE_BEDROCK: "1",
    CLAUDE_CODE_PROMPT_CACHE_TTL: "1h",
    CLAUDE_CODE_SUBAGENT_PROMPT_CACHE_TTL: "5m",
  },
};
```

`CLAUDE_CODE_PROMPT_CACHE_TTL` governs the main conversation, and `CLAUDE_CODE_SUBAGENT_PROMPT_CACHE_TTL` governs the remaining requests. The accepted values are `5m` and `1h`. The matching settings are `promptCacheTtl` and `subagentPromptCacheTtl`.

These per-bucket controls take precedence over `ENABLE_PROMPT_CACHING_1H`. If that variable is still exported in the container and inherited through `...process.env`, subagent requests stay at 5 minutes.